A Python script that plans observation nights for an astronomy club makes one call with a manual reasoning allowance, known as extended thinking. Its maintainer wants to see exactly what changes when Claude determines the amount itself, which is adaptive thinking.

The Anthropic Python SDK call before the move:

```python
client = anthropic.Anthropic()

client.messages.create(
    model="claude-opus-4-6",
    max_tokens=16000,
    thinking={"type": "enabled", "budget_tokens": 10000},
    messages=[{"role": "user", "content": "..."}],
)
```

The call after the move:

```python
client = anthropic.Anthropic()

client.messages.create(
    model="claude-opus-5-6",
    max_tokens=16000,
    thinking={"type": "adaptive"},
    output_config={"effort": "high"},
    messages=[{"role": "user", "content": "..."}],
)
```

The model changes from Claude Opus 4.6 to Claude Opus 5.6, `budget_tokens` disappears, and `output_config` now sets the thinking depth. The value `high` is only an example and is not a translation of the 10000-token budget. The maintainer starts from the recommended effort levels and compares them on real observation plans.